**Resuming a background session that is still running in Claude Code**

Pointing `--resume` at a running background session produced a more specific message from Claude Code 2.1.251 (August 28, 2026) onward: it spelled out the exact `claude attach <id>` command. The command also became easier to discover, because the CLI help started listing it:

```bash
claude --help
```

Five entries joined that help output in the release, which were `attach`, `logs`, `stop`, `respawn`, and `rm`.